**Decision guide: which dimension answers "who used these tokens?"**

The Claude API's beta endpoint `GET /v1/organizations/analytics/usage` breaks token usage out by the dimensions named in `group_by[]` and returns their values in each row's `group` object. It requires an API key with the `read:analytics` scope or an Admin API key, and organizations with HIPAA readiness enabled can't use it.

**To see individual identities, group by `actor`.** Attribution follows a fixed order: the user when one is attributed, then the service account, then the federated (cloud-platform) identity, and finally the API key. Expect null in three cases:

- The usage has no attributable identity.
- The usage belongs to users or federated identities, and the reader is a member who can see only some workspaces.
- The server can't render the identity. Distinct identities of this kind each keep their own row.

**To compare kinds of identity, group by `actor_type`.** Its values are `api_actor`, `federated_actor`, `service_account_actor` and `user_actor`, and it agrees with `actor.type` whenever `actor` is set.

**To track a credential, group by `api_key_id`.** It returns the tagged ID of the key that authenticated the requests, regardless of which identity `actor` resolves to. Usage that no API key authenticated reads null.

**To trace Claude Managed Agents work, use one of these dimensions:**

| Dimension | What it identifies |
|---|---|
| `agent_id` | The agent whose session incurred the usage |
| `deployment_id` | The deployment that started the session |
| `environment_id` | The environment the session ran in |

All three are null outside a managed session. A session that no deployment started also has a null `deployment_id`.